**Q: I'm new to Anthropic's financial-services repo. Is there anything in it built for investment bankers, and what does it cover?**

Yes. The anthropics/financial-services repository on GitHub contains the Investment Banking Plugin, found at `plugins/vertical-plugins/investment-banking`. It is a set of investment banking productivity tools for four kinds of work: equity research, valuation, presentations, and deal materials.

It is one of the repository's vertical plugins, which bundle skills, slash commands, and data connectors by financial-services vertical. The repository warns that nothing in it constitutes investment, legal, tax, or accounting advice. Its agents draft analyst work product for a qualified professional to review, and you remain responsible for verifying the outputs.